Compaction summaries are one of the places where a secret resurfaces after being written into a Claude Managed Agents system prompt or user message. Prompts and messages are included in those summaries, stored in the session's event history, and returned by `events.list()`. An API key placed there is durably persisted and can be read through the API for the life of the session. Do not embed keys in prompts or messages as a workaround for giving an agent access to a service.